`summary.best_variant` holds a variant id, such as `"v1"`, identifying the best variant in a hillclimb eval on Claude Platform. It sits in the optional `summary` object of `state.json` beside `summary.narrative`, a model-authored executive summary in markdown. The narrative is a running text: it is rewritten after every round and is finalized as a 4-part summary. Both fields are optional.

```ts
summary?: {
  narrative?:    string,  // markdown
  best_variant?: string,  // variant id
}
```